# Peer Review: A Teacher's Draft Plan for Using AI

A colleague shared the plan below after taking AI Fluency for K-12 Educators on Claude Academy. The comments measure it against the course's ethics lesson.

> **Draft:** "I will choose carefully which tasks I give to AI. Whatever it produces goes straight into my materials. AI counts as useful whenever it gives me an answer. This plan is final."

**Comment on sentences 1 and 2.** The draft covers half of the Delegation-Diligence loop, the outer loop that the course places around every AI interaction. You decide beforehand what is right to hand off, which your first sentence does. You also take responsibility afterward for what comes back, which your second sentence skips.

**Suggested fix.** Add Diligence, which means verifying, attributing and owning the final product. A revision could read: "I will check AI output against what I know, be transparent about AI's role, and stand behind the result."

**Comment on sentence 3.** Your values are missing here. The course points out that values already guide your teaching and advises tying them to AI in two ways: decide what you won't delegate, and decide what "useful" means in your practice. The draft names nothing that you refuse to delegate, and its definition of "useful" says nothing about you or your students as learners.

**Comment on sentence 4.** Remove "final." Ethical AI use is continuous in this course, and commitments are meant to be revisited as students, context and tools change. A replacement might be: "I will return to this plan when my class, my setting or my AI tools are different from today's."